A language learning app wants to know exactly which piece of content an Anthropic reviewer looked at, grouped by chat. The developer planned to group on a conversation identifier in the audit record, but that value is never filled in.

Access Transparency writes an `anthropic_access` activity to the Compliance API Activity Feed for each human view, and its `resource_details` object describes the content:

```json
{
  "resource_details": { "type": "message", "id": "msg_1234ABCD" }
}
```

`resource_details.type` is currently only `message`, and the enum is extensible for future resource types. `resource_details.id` identifies the accessed content and can be a string or null, so the parser has to accept both.

The empty value is `resource_details.parent`. It is meant to identify the content's parent, such as the conversation ID containing a message, but it's currently `null` or omitted until resources with parents are supported. Grouping by chat can't rely on it today.